An archaeology field-notes agent both condenses long dig diaries and gains new tools as equipment arrives. Its developer learns that the chosen model and platform offer neither of the betas built for these jobs, and asks whether some other request shape avoids the edit.

Under preserved thinking on Claude Platform, replayed `thinking` blocks are checked against the conversation before them, so append-only changes are the safe kind. Two betas supply an append-only form for shapes that otherwise have none: on-demand compaction (`compact-2026-09-04`), where thinking in the kept turns stays valid, and defining a tool inside a message (`inline-tools-2026-09-15`).

Where one of these betas is not available, the shapes that it covers have no append-only form. What remains is to measure and decide, and to freeze and replay. Check availability first: the compaction form's models differ by platform, and an unlisted model counts as unavailable.